NDA triage, contract review, vendor checks and signature requests are workflows that Claude Cowork has skills for through Anthropic's ready-made Legal plugin, which comes with connectors for Box, Egnyte, DocuSign, Slack and Atlassian. Capacity planning, change requests, process documentation and vendor reviews fall under a different bundle, the Operations plugin, whose connectors are Jira, Asana and Notion. A plugin in Cowork is a bundle of skills and connectors.